A studio's interactive fiction game has two branches in its reply handler: one shows a "the narrator declines" screen when a dedicated refusal field is filled, and another plays a sound clip attached to the reply. While testing Claude with the game's OpenAI Python SDK code, the developer notices that neither branch ever fires.

That follows from how the Claude API's OpenAI SDK compatibility layer builds responses. This layer lets an official OpenAI SDK call Claude models, and in its responses both `choices[].message.refusal` and `choices[].message.audio` are always empty. An empty `refusal` therefore tells the game nothing about the reply, and the `audio` request field is ignored as well.

The handler should take the reply from `response.choices[0].message.content`, which is fully supported, as is `choices[].finish_reason`. Conditions that wait for a value in `refusal` or `audio` should be removed from the Claude code path.